**Q: When the clinical-trial-protocol skill looks for published protocols to learn from, does it just google around?**

No. The research step of Anthropic's clinical-trial-protocol skill, part of the healthcare plugin in the anthropics/healthcare GitHub repository, limits that search to the ClinicalTrials.gov MCP Server and rules out generic web searches. Its constraint reads: "Use ONLY ClinicalTrials.gov MCP Server".

Claude is told to call the server's `get_trial_details` tool for relevant NCT IDs, the trial identifiers such as "NCT04267848", to retrieve protocol documents. It extracts protocol PDFs when they are available through the MCP interface, and it tells the user that it is searching for published protocols.